**How does an MCP client ask for a refresh token in plain OAuth 2.1 vs. OIDC?**

In pure OAuth 2.1 it can't ask, at least not through any standard mechanism. As Model Context Protocol proposal SEP-2207 (created 2026-02-04) explains, the Authorization Server makes the decision itself, looking at its own policies and at what the client is capable of, for example whether the client metadata lists the `refresh_token` grant type. OpenID Connect (OIDC) adds an explicit request: the `offline_access` scope. Authorization Servers that adopt the OIDC convention offer it too. The scope works in addition to the OAuth logic and does not replace it, so the server still has the final say. SEP-2207 records the accepted design, and the current MCP specification governs.